A team planning many recurring agent jobs on Claude Platform, such as nightly triage runs or hourly monitors, has an organization-wide ceiling to plan around. Up to 1000 cron-driven jobs of this kind can exist in one organization, and Anthropic support is the contact for a higher number. This ceiling is the limit on scheduled deployments in the Managed Agents beta.